An online bookstore has a PHP storefront and a Ruby job that writes catalog blurbs. Both build a Claude API client with no credential arguments. The servers carry several leftover ways to sign in, and the operations engineer needs to know which one will win.

In the PHP and Ruby SDK releases for API version `2026-10-21`, a client given no credential takes the first source that is set:

1. `ANTHROPIC_API_KEY`
2. `ANTHROPIC_AUTH_TOKEN`
3. The profile named by `ANTHROPIC_PROFILE`
4. The workload identity federation variables
5. The active profile on disk

For `Anthropic::Client.new` in Ruby, this sequence matches earlier versions. For `new Client()` in PHP, the last two places swapped: earlier releases picked the active profile ahead of the federation variables. A PHP server with both of those, and none of the first three, now authenticates through federation, so the engineer checks those hosts before upgrading.